To get a donor-database cleanup moving, a nonprofit's volunteer developer proposes a three-line patch: say yes automatically whenever the agent's connected CRM tools ask before making a change.

The patch would cancel the review step. In Claude Managed Agents (beta), built-in tools and MCP tools can ask for confirmation, and a handler that allows every such call makes the `always_ask` policy behave like `always_allow`.

The calls do need answers, though. A listener that handles only custom tools has no branch for them. The client must answer each `agent.tool_use` or `agent.mcp_tool_use` event whose `evaluated_permission` is `ask`, using a real decision. In Python, where `stream` is the session's event stream and `review_and_answer` is the nonprofit's own function that asks a staff member and sends the answer:

```python
for event in stream:
    match event.type:
        case "agent.tool_use" | "agent.mcp_tool_use":
            if event.evaluated_permission == "ask":
                review_and_answer(event)
```

Denying a call that asks for confirmation cancels it.